A tech lead at an entertainment company wants each domain's instructions kept in its own tidy unit, but she has watched conversations lose detail whenever one assistant passes work to another. Her fallback is one giant prompt.

Anthropic's guide to commerce agents, dated September 2, 2026, points to agent skills as the alternative. Skills give per-domain modularity and context control similar to subagents without the "handoff tax", meaning the lost state, extra tokens and added latency of passing work between agents. They avoid it because skill instructions load into the main agent, which already holds the entire history.

The guide backs this with Anthropic's comparisons across several enterprise deployments. A single agent with skills consistently outperformed both the one-prompt-for-everything design and the subagent design on quality, and often did so at a lower cost and latency per task.